**The `continue` field in Claude Code hooks**

`continue` is a universal field in Claude Code hook JSON output, and it defaults to `true`. Setting it to `false` makes Claude end its turn after the hook runs. When the hook runs inside a subagent, only that subagent stops.

```json
{ "continue": false, "stopReason": "Build failed, fix errors before continuing" }
```

The field doesn't block a `PreToolUse` tool call. A hook that needs to block the call must also return `permissionDecision: "deny"`.